**Q: We use Claude Code through Bedrock. Does an MCP-style late-connecting tool still rewrite the tool list mid-conversation, unlike first-party sessions?**

Not from Claude Code 2.1.268 onward. That release (September 10, 2026) brought Bedrock, Vertex and Foundry sessions in line with first-party sessions in two ways. First, the tool list stays byte-stable across a conversation: tools that connect late load deferred instead of rewriting the list. Second, the system prompt delivers environment, model and settings details as attachments. Both changes apply to all three providers, so the same behavior holds whether your team runs on Bedrock, Vertex or Foundry.